A DevOps engineer is setting up a long translation run across thousands of source files. If it stops halfway, he needs to pick up where it left off without guessing which files were finished.

Anthropic's code migration process for Claude Code, described in a July 16, 2026 article, says the work queue in step 3 (translate everything) should be mechanical. A batch script decides what is done by checking whether the translated file exists on disk. It then slices the pending files into batches for the implementer agents, the ones that write the translations. Because the queue is rebuilt from disk every time, the migration is resumable by construction: on the next run, the script looks at the disk again and hands out only the files still missing.